Claude Code can still be missing auto-updates, telemetry, release notes, and the `/feedback` command after someone changed a variable's value to `false` or `0` in order to bring them back. One variable explains this, because unlike most on/off variables it treats those two values as switched on. Nonessential traffic returns only once `CLAUDE_CODE_DISABLE_NONESSENTIAL_TRAFFIC` is unset. A settings file with this content still blocks the traffic:

```json
{
  "env": {
    "CLAUDE_CODE_DISABLE_NONESSENTIAL_TRAFFIC": "false"
  }
}
```

Removing the entry from the file takes effect the next time `claude` launches.